Dmitri tests software in VirtualBox on his Windows workstation. When he tries Cowork on the same machine, it fails to start with a virtualization error, even though Claude itself installed successfully.

Cowork in Claude Desktop for Windows runs in a virtual machine and requires the Windows Virtual Machine Platform feature. On a machine where VMware or VirtualBox is also installed, there is one more check: the Windows hypervisor should be set to launch at boot. From an elevated prompt, meaning one opened with administrator rights, Dmitri runs:

```
bcdedit
```

He looks for `hypervisorlaunchtype` in the output and confirms that it reads Auto. If it doesn't, he sets it:

```
bcdedit /set hypervisorlaunchtype auto
```

Afterward he restarts the machine, using Restart rather than a shutdown and power-on.